**Decision Guide: Adopt, Keep or Replace a Component in an Agent's Supply Chain**

The questions below draw on Anthropic's "Zero Trust for AI Agents" guide.

**Is the component a model service you do not host?** If you are not running local LLMs, consider where the service comes from. The guide mentions that Anthropic was among the first AI companies to achieve ISO 42001, a certification for responsible AI.

**Is it a tool you have not yet adopted?** Review the provider's security practices first. Examine its update mechanisms for supply chain risk, its incident history and its vulnerability response capabilities. Ask directly how the supplier is preparing for AI-accelerated exploit timelines and whether it scans its own code.

**Is it free and open source?** The assessment still applies. Download the software, examine the code yourself and evaluate the provider. A large community and long support history suggest that the original author is not directly adversarial. They do not rule out malware inserted by another submitter.

**Is it already in your dependency tree?** Check its health with OpenSSF Scorecard, which runs in CI, scores each dependency automatically on signals such as maintainer activity, signed releases, fuzzing coverage and branch protection, and helps flag unmaintained packages. The check matters because, as the guide notes, most supply chains are mostly open source and most open-source projects have no service-level agreement. Running it beside an AI Bill of Material (AI-BOM), which tracks AI components, gives models and code the same risk signals.

**Is it small, poorly scored and not actively maintained?** When all three hold, the guide recommends AI vendoring: a frontier model reimplements only the functionality you use. It says this is often safer than keeping the dependency and should be a standard response.